A junior associate at a research shop has been handed a colleague's earnings workbook and asked to list what is wrong with it. Her last attempt was a long email of scattered comments, and nobody could find the cells she meant.

The audit-xls skill, part of the earnings-reviewer agent plugin in Anthropic's GitHub repository anthropics/financial-services, addresses this by fixing the shape of the report. The skill is a set of written instructions for Claude, and it tells Claude to report a spreadsheet audit as a findings table with seven columns:

| # | Sheet | Cell/Range | Severity | Category | Issue | Suggested Fix |
|---|---|---|---|---|---|---|

Each numbered row gives the location of a problem by sheet and cell or range, how serious it is, what kind of problem it is, a description, and a proposed correction.